**The EFS transcripts role can delete transcripts from S3, so surely it can read them as well?**

Its policy gives it no way to fetch object contents, because `s3:GetObject` appears nowhere in it. In the Enterprise Frontier Safeguards (EFS) Amazon S3 Terraform file for a customer-held bucket, deletion across the transcripts prefix is tied to one source identity (the label a caller sets when assuming the role), `anthropic-efs-transcripts-removal`. Two statements depend on that label. `TranscriptsRemovalListsVersions` allows `s3:ListBucketVersions` when the prefix fits `transcripts/*`, and `TranscriptsRemovalDeletesVersions` allows `s3:DeleteObjectVersion` on objects under `transcripts/*`. A removal session can therefore enumerate transcript versions and delete them, but the role's policy does not let it download one.